**What does one resolved ticket really cost?**

Ingrid's manager at a software vendor asks what a single support ticket costs on their Claude API agent. Ingrid has been logging only the final response's tokens, which ignores the earlier tool-calling turns.

Cost per task has to cover every turn. In the Anthropic Python SDK, each response carries `usage`; she converts it to dollars with her own pricing helper, such as `usage_cost`, and sums across the loop with `cost += usage_cost(r.usage, model)`. The Claude Cookbook's cost optimization guide (August 9, 2026) then divides the eval total by the task count, tracking turns and correct answers too:

```python
total, correct, turns = 0.0, 0, 0
for task in tasks:
    decision, cost, n = run_agent(task)
    total += cost
    turns += n
    correct += decision == task["expected"]

per_task = total / len(tasks)
```

Here `run_agent` is her loop, returning the decision, summed cost and turn count.